**Q: I'm pretty new to PagerDuty and nervous about setting up a rotation wrong. What does a new schedule look like in the API, and can I test it before it goes live?**

You can. `POST /schedules/preview` dry-runs a schedule definition and shows the rendered rotation without creating anything. When the result looks right, create it with `POST /schedules`. The pagerduty-api skill in Anthropic's claude-tag-plugins repository shows the `schedule` object in the body like this:

```json
{"type":"schedule",
 "name":"<name>",
 "time_zone":"<time zone>",
 "schedule_layers":[{
   "start":"<start>",
   "rotation_virtual_start":"<virtual start>",
   "rotation_turn_length_seconds":604800,
   "users":[{"user":{"id":"<user id>","type":"user_reference"}}]
 }]}
```

Every layer holds `start`, `rotation_virtual_start`, `rotation_turn_length_seconds` and `users`. The example turn length of 604800 seconds is one week, and each person in `users` is given as a `user_reference` object.